**Five mistakes that spoil a connector sign-up test**

Sign-up from your connector, part of the Signing in with Claude beta, puts a **Continue with Claude** dialog box in front of people who add your connector in Claude. These errors undermine the test that should precede launch.

**Waiting to test until the dialog box is live.** After Anthropic enables it, there is no way to show it to testers alone. The connector's test page on claude.ai presents the dialog box on every click of **Connect** or **Test again**, and using it doesn't start a review.

**Testing with an email address your product already knows.** The test is meant to create a new account, so your product must have no account matching the Claude account's email address. The browser must also be logged out of your product.

**Borrowing a work account.** Any test account has to be able to add connectors. On a Team or Enterprise plan, the test might be blocked or might add the connector for the whole organization. Pick a Free, Pro, Max or Ultra account where possible.

**Ignoring the Who can link setting.** When the OAuth app's **Settings** tab in the Claude Console shows **Test users only**, three jobs come before deployment. Put the test account's email address on the **Test users** list. Limit the Claude sign-in button to testers, for example with a cookie check, or else every visitor to the login page meets a button that fails for them. Confirm that the login page identifies the test browser as a tester's.

**Leaving the test state behind.** Finish by removing the connector from Claude, deleting the account the test made in your product, and logging out.